# Troubleshooting: the method name you guessed is not on a beta organization group (Anthropic Rust SDK)

**Symptom.** Code written against `client.beta().organization()` in the Anthropic Rust SDK calls a method such as `create`, `update` or `delete` that the group does not have.

**Cause.** These beta groups do not share one set of method names.

**`delete` on `plugins().installation_settings()`.** The name is `remove(InstallationSettingRemoveParams)`, a `DELETE` on `/v1/organizations/plugins/{plugin_id}/installation_settings/{target}` returning `BetaDeletedPluginInstallationSetting`. `update(InstallationSettingUpdateParams)` is the `POST` on that path, returning `BetaPluginInstallationSetting`. `list(InstallationSettingListParams)` (`GET /v1/organizations/plugins/{plugin_id}/installation_settings`) returns `Page<BetaPluginInstallationSetting>`.

**`create` on `connector_request_blocks()`.** Use `set(ConnectorRequestBlockSetParams)`, a `POST` to `/v1/organizations/connector_request_blocks/{directory_connector_id}` returning `BetaConnectorRequestBlock`. The same path serves `retrieve(ConnectorRequestBlockRetrieveParams)` (`GET`, same type) and `delete(ConnectorRequestBlockDeleteParams)` (`DELETE`, `BetaDeletedConnectorRequestBlock`). `list(ConnectorRequestBlockListParams)` (`GET /v1/organizations/connector_request_blocks`) returns `Page<BetaConnectorRequestBlock>`.

**Any write on `connectors()`.** Its own methods are two reads: `retrieve(ConnectorRetrieveParams)` (`GET /v1/organizations/connectors/{connector_id}`, `BetaConnector`) and `list(ConnectorListParams)` (`GET /v1/organizations/connectors`, `Page<BetaConnector>`).

**`update` or `delete` on `plugins().versions()`.** The group has `create`, `retrieve`, `list` and `download`. `create(VersionCreateParams)` (`POST /v1/organizations/plugins/{plugin_id}/versions`) and `retrieve(VersionRetrieveParams)` (`GET /v1/organizations/plugins/{plugin_id}/versions/{version}`) return `BetaPluginVersion`, and `list(VersionListParams)` (`GET /v1/organizations/plugins/{plugin_id}/versions`) returns `Page<BetaPluginVersion>`.

**`create` or `delete` on `plugin_marketplaces()`.** Apart from two validation methods, the group has three. `retrieve(PluginMarketplaceRetrieveParams)` (`GET`) and `update(PluginMarketplaceUpdateParams)` (`POST`) use `/v1/organizations/plugin_marketplaces/{marketplace_id}` and return `BetaPluginMarketplace`. `list(PluginMarketplaceListParams)` (`GET /v1/organizations/plugin_marketplaces`) returns `Page<BetaPluginMarketplace>`.